**The WACC Sheet in the dcf-model Skill**

The dcf-model skill, part of the model-builder agent plugin in Anthropic's financial-services GitHub repository, directs Claude to build discounted cash flow (DCF) valuation models in Excel. One sheet of the workbook is devoted to the weighted average cost of capital (WACC), and its template is organized into four blocks.

The first block calculates the cost of equity from three inputs: the risk-free rate (10-year Treasury), beta (5-year monthly) and the equity risk premium. The second handles the cost of debt, listing the credit rating, pre-tax cost of debt, tax rate and after-tax cost of debt. Capital structure comes third. The fourth block is the WACC calculation, which shows a weight, a cost and a contribution for equity and for debt.

Three values are linked from the DCF sheet: the tax rate, the current stock price and shares outstanding. Hardcoded entries such as the risk-free rate, beta, total debt and cash are marked as yellow inputs. Cost of equity and after-tax cost of debt are calculated blue cells, and the final WACC is a green output.

These formulas connect the capital structure block to the result, with EV standing for enterprise value:

```
Market Cap = Price × Shares
Net Debt = Total Debt - Cash
Enterprise Value = Market Cap + Net Debt
Equity Weight = Market Cap / EV
Debt Weight = Net Debt / EV
WACC = (Cost of Equity × Equity Weight) + (After-tax Cost of Debt × Debt Weight)
```

Both weights divide by enterprise value, and the debt weight uses net debt, meaning total debt after cash is subtracted.